**What Claude Enterprise calls the places where members work with Claude**

Members of an organization can meet Claude in more than one place: one person talks to it in Claude chat, another works in Claude Cowork, an engineer runs Claude Code, and someone else uses Claude for Microsoft 365. Claude Enterprise calls each of these places a surface. A single Claude Enterprise contract may cover several. For most contracts, though not necessarily all, the organization is free to turn on any surface that its contract includes.